**Q: I assumed the FreshBooks connector's "get" tools only cover invoices and payments. Is that all Claude can fetch?**

No, there are more. The FreshBooks connector for Claude has six "get" tools in its `accounting` group:

```
accounting__get_client
accounting__get_estimate
accounting__get_expense
accounting__get_invoice
accounting__get_payment
accounting__get_recurring_template
```

Besides invoices and payments, then, the names cover a client, an estimate, an expense and a recurring template. These six are separate from the connector's report tools, which also use "get" in their names but carry the `accounting-reports` prefix, as in `accounting-reports__get_balance_sheet_report`. The whole connector is read-only and does not make changes in your FreshBooks account.